**Q: We add new workspaces all the time. Do I have to update our Claude API federation rule for each one?**

Not if you set `applies_to_all_workspaces` to true. That enables the federation rule for every workspace in the organization, including ones created later.

```json
"applies_to_all_workspaces": true
```

With that flag on, `workspace_ids` is ignored at token exchange time, even though the list may still be non-empty. The target service account must still be a member of the workspace resolved at exchange, and it is implicitly a member of the default workspace.

If you prefer to enable workspaces one by one, `workspace_id` is required when you create the rule, and you add more through the `/federation_rules/{federation_rule_id}/workspaces` sub-resource.